To help a new contractor, the maintainer of a font-subsetting service is writing one-line descriptions for a collection of saved API requests. The agent's commands run on the service's own machines, and she wants each description to show how that request's data is handled.

This arrangement is a self-hosted sandbox in Claude Managed Agents, a beta feature that needs the `managed-agents-2026-04-01` header. Its data handling status covers three endpoints:

- `/v1/agents`
- `/v1/sessions`
- `/v1/environments`

All three get the same description. They are not eligible for HIPAA, and they are not eligible for zero data retention (ZDR), apart from self-hosted Managed Agents under Legacy ZDR. For the `/v1/sessions` requests she can add one more sentence: sessions are stateful resources, and transcripts persist until you delete them.